`onCloudRecordingStatus` and `onUserRecordingConsent` are recording callbacks that the Zoom plugin's Linux `BotDelegate` example for the Zoom Video SDK implements as empty stubs. Its network and security stubs include `onProxyDetectComplete()`, `onProxySettingNotification`, `onSSLCertVerifiedFailNotification` and `onUserVideoNetworkStatusChanged`. The cloud recording callback receives a `RecordingStatus` and an `IZoomVideoSDKRecordingConsentHandler*`.

```cpp
virtual void onCloudRecordingStatus(RecordingStatus, IZoomVideoSDKRecordingConsentHandler*) override {}
virtual void onUserRecordingConsent(IZoomVideoSDKUser*) override {}
virtual void onProxyDetectComplete() override {}
virtual void onProxySettingNotification(IZoomVideoSDKProxySettingHandler*) override {}
virtual void onSSLCertVerifiedFailNotification(IZoomVideoSDKSSLCertificateInfo*) override {}
virtual void onUserVideoNetworkStatusChanged(ZoomVideoSDKNetworkStatus, IZoomVideoSDKUser*) override {}
```